# Team Chat API and Chatbot API Compared: Scopes and Environment Variables

The Zoom plugin for Claude (`partner-built/zoom-plugin` in the `anthropics/knowledge-work-plugins` GitHub repository) includes a team-chat environment setup guide that covers two Zoom interfaces. The Team Chat API handles user-level messaging, and the Chatbot API works at the bot level. They differ in how their OAuth scopes, the permissions the app holds, are obtained, and in what goes into the `.env` file.

## Scopes

| | Team Chat API | Chatbot API |
|---|---|---|
| How they are added | Manually, on the app's Scopes page | Automatically, when Team Chat Subscription is enabled |
| Count | Four | Three |

For the Team Chat API, the developer adds `chat_message:write` to send messages, `chat_message:read` to read them, `chat_channel:read` to list channels and `chat_channel:write` to create or manage channels.

For the Chatbot API, Zoom adds `imchat:bot` for basic chatbot functionality, `team_chat:read:list_user_channels:admin` for listing channels and `team_chat:read:list_members:admin` for listing members.

## Environment files

The user-level file holds the client credentials, the OAuth callback address and a port:

```bash
# .env file
ZOOM_CLIENT_ID=your_client_id_here
ZOOM_CLIENT_SECRET=your_client_secret_here
ZOOM_REDIRECT_URI=http://YOUR_DEV_HOST:4000/auth/callback

PORT=4000
```

The bot-level file keeps the same client credentials and port, and adds three values:

```bash
# .env file
ZOOM_CLIENT_ID=your_client_id_here
ZOOM_CLIENT_SECRET=your_client_secret_here
ZOOM_BOT_JID=v1abc123xyz@xmpp.zoom.us
ZOOM_VERIFICATION_TOKEN=your_webhook_secret_token
ZOOM_ACCOUNT_ID=your_account_id

PORT=4000
```

`ZOOM_BOT_JID` carries the Bot JID listed under the chatbot's Bot Credentials. `ZOOM_VERIFICATION_TOKEN` carries the webhook secret token, which is used to verify webhook signatures, and `ZOOM_ACCOUNT_ID` carries the Account ID.